To keep a credential from reaching some other destination, Claude Code refuses to follow redirects when it asks a gateway for its model list. A gateway whose only redirect upgrades `http` to `https` is affected like any other: discovery fails without a visible error. The fix on the operator's side is to answer the request right at the base URL set in `ANTHROPIC_BASE_URL`. This rule belongs to gateway model discovery and its `GET /v1/models?limit=1000` request.